A results column in an eval of a Claude application should describe the model and nothing else. If an infra error, a clipped response, a tool that broke or a delay caused by retrying ends up beside real model results, the model takes the credit or blame for what the surrounding code did. That mix-up is called conflation, and it is the central failure mode of harness design, the part of eval work concerned with code around the model call.